**Q: I've run contract reviews for years, and the slow part is always comparing terms across several agreements. Does the Chamelio integration with Claude cover that, or only single-document lookups?**

It covers questions that span several contracts. The Chamelio connector lets Claude delegate multi-contract questions and comparisons to the Chamelio agent, which is Chamelio's own AI legal agent. In that arrangement, Claude hands the complex question over to the agent. Delegation sits alongside the connector's direct search abilities, where Claude finds contracts by name or structured fields and reads their extracted fields, summaries and attributes. As with every tool in the connector, delegation runs as the signed-in Chamelio user.